The support tool for a concert ticketing site needs Claude's label to pick a queue and its short description to display to the agent. The developer has been splitting the reply on line breaks, which is fragile.

When a ticket classification prompt for the Claude API asks for the summary in `<summary>` tags and the label in `<intent>` tags, each part sits in its own XML tags. Regular expressions can then pull out the two parts separately. In Python, with `summary_and_intent` holding the response text:

```python
import re

summary_match = re.search(
    r"<summary>(.*?)</summary>", summary_and_intent, re.DOTALL
)
summary = summary_match.group(1).strip() if summary_match else ""

intent_match = re.search(r"<intent>(.*?)</intent>", summary_and_intent, re.DOTALL)
intent = intent_match.group(1).strip() if intent_match else ""
```

Code can now act on either value alone. The ticketing site uses only `intent` to decide who gets the ticket and shows `summary` on the agent's screen.